The **Request higher limits** form in the Claude Console is unavailable to a Claude Platform on AWS organization that has HIPAA readiness enabled, a Zero Data Retention (ZDR) arrangement, or customer-managed encryption keys (CMEK) turned on. Holding both IAM actions, `aws-external-anthropic:ListAccountRateLimitIncreaseRequests` and `aws-external-anthropic:CreateAccountRateLimitIncreaseRequest`, doesn't change that: the page displays **Contact sales**, or sending produces an error. These organizations give the same details to their Anthropic account representative or Anthropic support. All other organizations may use those contacts too.